**Rules for `meta` keys in Claude Code channel notifications**

The `meta` param of `notifications/claude/channel` accepts only keys that are identifiers, built from letters, digits and underscores. This notification is how a channel, an MCP server in Claude Code's research preview channels feature, pushes an event into a session, and each valid `meta` entry becomes an attribute on the `<channel>` tag. A key such as `run_id` qualifies. A key that contains a hyphen or any other character is dropped silently.

```ts
// TypeScript
meta: { run_id: '1234' }     // kept
meta: { 'run-id': '1234' }   // silently dropped
```